Linear Integration Metrics is the part of the sample Claude Code Productivity Report, in Anthropic's `claude-code-monitoring-guide` repository, that draws on the Linear MCP integration. It reports issues completed, issues created, development issues in progress, completion ratio and average issue age. With its sample data these read 9, 15, 6, 60% and 1 day. It also lists active development tickets grouped by priority, placing five under "High Priority Issues" and one, KAS-13, under "Lower Priority".